**Is there a way to hook Claude up to the ADITUS Evo event platform?**

Yes. ADITUS Evo is listed in the Claude marketplace at claude.com/marketplace/plugins/aditus-evo, and the listing carries an "Add to Claude" option. It is an MCP connector, meaning a connector built on the Model Context Protocol, which lets an AI assistant call an outside system's tools. Its job is to link AI assistants with the ADITUS Evo platform so that event data held there can be reached in conversation. The connector shares its name with the platform it connects to, so "ADITUS Evo" can refer to either the Claude marketplace entry or the event platform behind it.